**Annotated listing: a cloud environment with limited networking (Managed Agents, Go)**

The call below creates an *environment*, a named Claude Managed Agents resource that holds configuration such as network settings. It assumes that `client` is an Anthropic Go SDK client. The numbered comments match the notes that follow.

```go
ctx := context.Background() // (1)

environment, err := client.Beta.Environments.New(ctx, anthropic.BetaEnvironmentNewParams{
    Name: "report-builder-env",
    Config: anthropic.BetaEnvironmentNewParamsConfigUnion{ // (2)
        OfCloud: &anthropic.BetaCloudConfigParams{
            Networking: anthropic.BetaCloudConfigParamsNetworkingUnion{ // (3)
                OfLimited: &anthropic.BetaLimitedNetworkParams{
                    AllowPackageManagers: anthropic.Bool(true), // (4)
                    AllowMCPServers:      anthropic.Bool(true),
                },
            },
        },
    },
})
if err != nil { // (5)
    panic(err)
}
fmt.Println(environment.ID)
```

1. A context is the first argument. The second is an `anthropic.BetaEnvironmentNewParams`, filled in here with `Name` and `Config`.
2. `Config` is union-typed, meaning that it takes one of several shapes. The Go SDK models such a parameter as a struct whose name ends in `Union`, and the `Of...` field that you fill decides the variant. Pointing `OfCloud` at a `BetaCloudConfigParams` makes this a cloud environment.
3. Network settings sit one level down, in the `Networking` field of the cloud configuration. This is a second union, and `OfLimited` chooses limited networking.
4. Limited networking has two boolean fields shown here. `AllowPackageManagers` permits package managers, and `AllowMCPServers` permits MCP servers. Each value is wrapped in the helper `anthropic.Bool(...)`; the matching helper for text values is `anthropic.String(...)`.
5. Two values come back. Test `err` before touching `environment`, then read `environment.ID`, an identifier of the form `env_...`.